A change-request form from the network team at a moving company asks for destination, port and protocol, one row per rule. The developer of its crew-scheduling assistant has to fill it in before deploying.

For MCP tunnels on Claude Platform (research preview) installed with Docker Compose, the host needs this outbound connectivity:

| Destination | Port | Protocol |
|---|---|---|
| `api.anthropic.com` | 443 | TCP |
| The tunnel edge | 7844 | TCP and UDP |

If the form allows one protocol per row, port 7844 takes two rows, since both TCP and UDP are needed. While the request is processed, she confirms the host's other prerequisites. Docker and Docker Compose must be installed. At least one MCP server must be running and reachable from the host at the addresses she will list under `routes`, the proxy's map from subdomain to upstream URL.